The operations lead at a grocery delivery company is uneasy about letting an automated assistant edit baskets. What stops it from adding an item that it never looked up, or changing a basket without limit?

In the storefront-mcp-server of anthropics/commerce-agents, the MCP server that a hosted shopping agent on Managed Agents calls, all three cart write tools are gated. Provenance here is the per-connection record that reads such as `search_products` and `get_product_details` build up.

| Tool | Rule |
|---|---|
| `add_to_cart` | provenance-gated and capped |
| `update_cart_item` | provenance or cart membership; capped |
| `remove_from_cart` | provenance or cart membership |

Adding depends on provenance. Updating and removing accept either provenance or the item's membership in the cart. Caps apply to adding and updating, and they belong to the `ShoppingAgentConfig` that `build_server` takes. The repository's `docs/safety.md` lists what the executor enforces.